# Design note: controlling shell execution from Claude Code skills

## What skills can run

Claude Code skills support dynamic context injection. Shell commands embedded in the skill run before its content goes to Claude, and their output is substituted in, so Claude works from actual data instead of seeing the command. There are two forms. The inline form is `` !`<command>` ``. Multi-line commands go in a fenced code block opened with ` ```! `:

````markdown
## Environment
```!
node --version
git status --short
```
````

The executing tool depends on the skill's `shell` frontmatter key and the machine. `shell: powershell` uses the PowerShell tool when that tool is enabled. `shell: bash` on a machine without bash fails the invocation. Every remaining case uses the Bash tool if bash is available and the PowerShell tool if it isn't.

## Turning it off

An administrator who does not want skills to run these commands can set:

```json
{
  "disableSkillShellExecution": true
}
```

With this setting, each command is swapped for the text `[shell command execution disabled by policy]` and is not run.

## Scope

The setting applies to skills and custom commands from these sources:

- user
- project
- plugin
- synced
- additional-directory

Bundled skills and managed skills are unaffected.

## Placement

Managed settings are the most useful home for the key, because users cannot override it there. A covered skill that depends on injected data will receive the policy text in place of that data.